**How to audit references before a UGC video with the QuickDesign CLI skill**

Rule 11 of the QuickDesign CLI skill (`quickdesign`, in the anthropics/claude-plugins-community repository) tells Claude to stop before generating when a user wants a UGC (user-generated content style) video and has supplied only a product photo. Seedance 2.0 R2V, the reference-to-video model, needs anchored references for the product, the avatar or creator, and the scene or location. The skill says that an avatar described only in prose leads Seedance 2.0 R2V to hallucinate a generic-looking person, usually a synthetic-feeling Caucasian woman in her 20s, and that the scene then reads as stock B-roll.

1. **Check the product image.** Pass it with `--reference-image` and label it `@Image1` in the prompt.
2. **Check the avatar image.** A supplied one goes in as a separate `--reference-image`, labelled `@Image2`. If none was supplied, call the `AskUserQuestion` tool first with three options: upload a creator headshot, pick from the QuickDesign avatar library (5,000+ portraits), or proceed with a prose-described creator and accept the risk of a synthetic look. Recommend the library when the user gave only a brief.
3. **Check the scene image.** For a kitchen scene, a bathroom mirror selfie or an office desk POV, ask whether a photo of the actual room exists, and pass it as `@Image3` if it does.
4. **Write the call.** The labels identify the subjects, and the prose covers only the action and the quoted speech.

```bash
quickdesign video generate --provider seedance \
  --reference-image product.jpg \
  --reference-image avatar.jpg \
  --reference-image scene.jpg \
  --aspect-ratio 9:16 --duration 12 --resolution 1080p \
  -p '@Image2 in @Image3, holds @Image1 toward camera. She says: "..." No music score. No subtitles or on-screen text.' \
  -o seg1.mp4 --wait
```